**Showing an announcement or withholding iOS Simulator tools in Claude Desktop**

An organization can withhold Claude's iOS Simulator tools in Claude Desktop by saving the following on the Enterprise Admin Console's **Claude Code** page:

```json
{
  "disableMobileSimulatorTools": true
}
```

It can also put a message in front of people who use the Code tab, although anyone in an SSH session won't see it. The setting for that message is `companyAnnouncements`, entered in the same JSON editor. Both behaviors depend on the user having Claude Desktop version 20.24353.0 or later.